# Briefing: The Knowledge Graph's Role in ELA Differentiation

**Subject.** The `k12-lesson-differentiation` skill in Anthropic's k12-teacher-skills repository adapts lessons into Below, At and Above tiers. Its English language arts (ELA) reference draws on the Learning Commons Knowledge Graph (KG), a Claude connector that provides academic standards and the progressions beneath them.

**Grounding depends on the connection.** The skill's Step 2 is called "Ground in standards." With the KG connected, Claude is directed to the ELA portion of `references/learning-commons-kg.md`. Without it, Claude is told to proceed from best knowledge and to add a disclaimer footer to the teacher plan.

**State matters when it is known.** If Step 0 has identified the teacher's state, the state's ELA framework codes are to appear in all output. Claude also passes the jurisdiction in the KG call, following `learning-commons-kg.md`.

**Prerequisites shape the Below tier.** The KG may name a prerequisite standard. When it does, the reference has Claude determine which reading or writing skill students already possess from that standard. The below-level scaffold is then built to carry students from that skill to the grade-level task.

**The original standard remains the target.** Rule R2 requires every tier to address the lesson's original standard and keeps every learning component in play. ELA lessons frequently combine reading comprehension, vocabulary and writing, and R2 has each strand that is present scaffolded for below-level students and never dropped. The reference also says that the standard's most demanding element, such as identifying an author's argument, is the part those students most need to face with supports.